# Per-developer AWS cost attribution in the Claude apps gateway

The Claude apps gateway forwards developers' model requests to the providers listed under `upstreams` in `gateway.yaml`. With an Amazon Bedrock upstream in its default setup, the gateway signs requests with one credential. AWS therefore records the traffic of the whole team under a single IAM principal and has no way to tell one developer's usage from another's.

The `session_name` key in the upstream's `assume_role` block changes that. With `session_name: email`, the gateway signs each developer's model requests with an assumed-role session that belongs to that developer and carries their email as its name. The gateway must run Claude Code v2.1.281 or later.

```yaml
upstreams:
  - provider: bedrock
    region: us-east-1
    auth: {}
    assume_role:
      role_arn: arn:aws:iam::123456789012:role/claude-gateway-bedrock-user
      session_name: email              # or sub
```

Here `auth: {}` is the gateway's own role, whose only job is calling AWS STS to assume the role in `role_arn`. A second AWS account isn't needed, since the assumed role can live in the account the gateway runs in.

The setting applies to one upstream at a time. Full coverage means putting `assume_role` with `session_name` on every `bedrock` upstream and every `mantle` upstream (the provider for Bedrock's Mantle endpoint, which accepts `assume_role` from v2.1.318). Upstreams that authenticate with `aws_bearer_token` are the exception: they can't take `assume_role`, so their requests remain under one principal.

A session name doesn't always match the email character for character. ASCII letters, digits and the characters `_+,.@-` are kept as they are, and anything else is written as `=XX` hex, once for each UTF-8 byte. When a name runs past 64 characters, the gateway uses a prefix plus a hash.